Claude Opus 4.8 (`claude-opus-4-8`) shares its API surface with Claude Opus 4.7. Migrating from 4.7 therefore takes a model-ID swap plus prompt re-tuning and introduces no new breaking changes. Within the Opus 4 series it is the most capable model: highly autonomous, strong on long-horizon agentic work, knowledge work and memory, and clearer and warmer in its writing. Its 1M context window is billed at standard API pricing, with no long-context premium.